Deliverables produced and Task outcomes are two separate sections of a smart report, the Claude Enterprise analysis of a team's Claude usage. Deliverables produced groups sessions according to the type of output they produced, for example analysis, documentation, content drafts, and code. Task outcomes shows what each session produced.